The JWT library chosen by a food-truck locator app picks its verification method from whatever algorithm the incoming token claims. A developer is about to point it at tokens for customers' Claude agents.

That default needs tightening for workload authorization grants, the short-lived JWTs Anthropic signs for agents in Claude Managed Agents (beta, available by request). The authorization server takes the `kid` from the grant's header, finds the issuer's key that it identifies, and verifies the signature with that key. The grant's `alg` must equal the `alg` of that key, currently `ES256`.

```json
{
  "alg": "ES256",
  "typ": "oauth-wag+jwt",
  "kid": "key-..."
}
```

A grant that declares `none` or any HMAC algorithm must never be accepted, whatever the library would allow. A failed check gets a standard OAuth error such as `invalid_grant`.